How long should you pause before stopping sandboxes when redeploying an old self-hosted Claude Managed Agents release on Docker Compose? Two minutes is right for an unmodified setup, and the pause lets idle sandboxes save their memory store files. A customized stack needs its own figure, which is 1 minute more than `CMA_SANDBOX_MAX_IDLE`. For instance, an idle setting equal to 5 minutes means a 6-minute pause. The value to use is the one in the `.env` of the new release.